Rollback logic takes up half of a network-sync script at an online auction house. The author fears that an edit adding two ranges and dropping a third could fail midway, leaving Claude's permitted addresses half changed. A test also complains that the ranges come back in a different order than they were sent.

With the Claude Admin API's IP allowlist endpoints (beta), `POST /v1/organizations/ip_allowlist` saves all of its changes or none of them, so the code that cleans up a partial write can go.

The reordering is expected. The response holds the new list sorted as text. Sending `["198.51.100.0/24", "203.0.113.0/24", "2001:db8::/48"]` returns:

```json
["198.51.100.0/24", "2001:db8::/48", "203.0.113.0/24"]
```

The test should compare the ranges without regard to order. The response also carries a new `ip_ranges_version`, which identifies the list that was just saved.